**"ReAct agent" notebook in the Claude Cookbook**

"ReAct agent" is a Python notebook in the Claude Cookbook, published on March 2, 2024. It shows how to create ReAct agents with LlamaIndex, using Claude as the LLM, for tool-based reasoning and action workflows. A ReAct agent alternates between reasoning about a task, calling a tool and reading the tool's response. The notebook has two parts. The first builds an agent over simple calculator tools that add and multiply integers. The second builds an agent over QueryEngine tools, which perform RAG (retrieval-augmented generation) on Uber and Lyft 10-K filings.